**My Ruby script sends a Claude request near the top, and the `OpenTelemetry::SDK.configure` block is further down. I want that first request traced too. Anything to change?**

Move the configure block above the request. For the Anthropic Ruby SDK, the tracer provider has to be registered before the first call that should be traced, and your script currently does the two steps in the opposite order. A correct sequence looks like this:

```ruby
require "anthropic"
require "opentelemetry/sdk"

OpenTelemetry::SDK.configure do |config|
  config.add_span_processor(
    OpenTelemetry::SDK::Trace::Export::SimpleSpanProcessor.new(
      OpenTelemetry::SDK::Trace::Export::ConsoleSpanExporter.new
    )
  )
end

client = Anthropic::Client.new
# traced calls go after this point
```

The `OpenTelemetry::SDK.configure` block is the registration step here, and this version prints each span to the console. Calls such as `client.messages.create` belong after it.